**Which retention rules cover migrated Claude Science projects**

An Enterprise admin's data retention settings for projects apply to Claude Science projects brought over from the standalone app, along with their chats. Artifacts, skills, memories, and other items may be handled under different rules. For a Team organization, Anthropic's standard data retention practices govern the added copies. These rules concern only work that members chose to add, since unadded work isn't moved. Added work lives in the organization's Claude account.